The buyer-list skill in the Investment Banking plugin of anthropics/financial-services puts quality over quantity, stating that "a focused list of 30-40 well-researched buyers beats a list of 200 names". It instructs Claude to always ask the seller whether there are buyers they want included or excluded. The list is also meant to change as the sale process progresses, with buyers moved between priority tiers based on feedback.